Priya is starting a small backend that talks to Zoom's API, and she wants to set up her configuration file once instead of discovering missing settings one error at a time. She asks which values belong in it.

The Zoom plugin in Anthropic's knowledge-work-plugins GitHub repository (`partner-built/zoom-plugin`) has a reference for this in its rest-api skill. It lists five standard `.env` keys for Zoom REST API integrations:

```
ZOOM_CLIENT_ID
ZOOM_CLIENT_SECRET
ZOOM_ACCOUNT_ID
ZOOM_REDIRECT_URI
ZOOM_WEBHOOK_SECRET
```

Priya does not need all five in every project. The first two are always required. `ZOOM_ACCOUNT_ID` is for Server-to-Server OAuth mode, `ZOOM_REDIRECT_URI` is for User OAuth mode, and `ZOOM_WEBHOOK_SECRET` is needed if the integration receives events. Each value comes from a page in Zoom Marketplace.